**Q: Just checking I've read this correctly: Redacta does its work locally and doesn't send the text to an outside service?**

That matches what Redacta's listing on the Claude marketplace says. The plugin replaces patient identifiers and personal data with labelled tokens, and the listing states: "All processing happens locally in the server process — it makes no network calls and stores nothing." Three claims are contained in that sentence: the processing is local, the plugin makes no network calls, and it stores nothing. The listing's tagline makes the same point with the words "on-device, nothing leaves your machine". These statements are the listing's description of Redacta's own processing.